# Decision Guide: Which Role Should Configure Claude Tag?

Claude Tag, the Claude app in Slack, lets an organization delegate setup so that the people doing it need not hold the Owner role. Many of the choices involve bundles, which are named sets of connectors, repositories, allowed domains, plugins, and instructions for one kind of work.

**The person looks after a few specific channels.** Name them a **channel manager**. This is a member of your Claude organization who is assigned particular channels. In each assigned channel, they set the default model, manage credentials and plugins in the channel's own bundle, and add repositories. The repositories they can add are those their own GitHub account is an admin of.

**The person runs Claude Tag across workspaces and channels.** Make them a **Claude Tag admin** by giving them a custom role that includes the **Claude Tag Admin** permission. This permission is available on the Enterprise plan. A Claude Tag admin manages bundles, decides where each applies, and edits workspace and channel settings.

**The person also decides who manages channels.** The **Claude Tag Admin** permission needs a companion setting. A Claude Tag admin can add and remove channel managers when their role also sets **Identity & Access** to **Can manage**.

**The person wants a bundle on every channel with a similar name.** A single bundle can apply in many places, and applying it to all channels whose names match a pattern is an option an Owner has.

| Need | Role |
| :- | :- |
| Set up assigned channels | Channel manager |
| Manage bundles and where they apply | Claude Tag admin (Enterprise) or Owner |
| Add or remove channel managers as a Claude Tag admin | Role with **Identity & Access** at **Can manage** |
| Apply a bundle by channel name pattern | Owner |